Someone who wants to begin using Claude for Sheets with little setup can start from a workbook that already exists. Anthropic supplies one, and the user's first step is to make a copy of it. That ready-made file is the Claude for Sheets template workbook. The advice reflects the Claude documentation as used in the July 2, 2024 Claude Cookbook guide on retrieval augmented generation (RAG), where it was the reference answer to a question about getting started quickly.